**Seeing where a Code tab session runs and what it changed**

While working with Claude Code in Claude Desktop's Code tab, you may want a glance at three things: where the conversation runs, the changes it has made, and what it currently has running. Cards next to the chat report all three. They don't show until the session has started, and a chat that is too narrow leaves them out. Together these cards are called the session details panel.